**Q: What changes about the workers and wave size once `/math-proof:siege` escalates?**

The Escalation rule in the math-proof plugin's siege skill starts at round ESC_ROUND and holds while no complete written proof or refutation of the goal is in hand. It tells the judge that the workers, which the brief calls "engines", have a much larger thinking budget than those of the opening rounds. The wave, meaning the batch of queries sent out in a round, may hold up to `{CAP}` queries. The judge is instructed to use most of that cap and to spend it on the missing statement of its chain, the one step the proof still lacks, stated in full. Surveys and breadth for its own sake are excluded.